**`cost.list` with `actor_types` for per-user cost by product (Python)**

`client.beta.organization.analytics.cost.list` queries cost in the beta Usage and Cost Analytics API. Passing `actor_types=["user_actor"]` and `group_by=["actor", "product"]` breaks cost down by user and product. Dimensions sit under `row.group` and the amount under `row.cost`. The legacy Claude Enterprise method `client.beta.organization.analytics.user_cost_report.list(...)` instead exposes `row.actor.user_id` and `row.amount` directly on the row.

```python
import anthropic

client = anthropic.Anthropic()

rows = client.beta.organization.analytics.cost.list(
    starting_at="2026-09-01T00:00:00Z",
    ending_at="2026-10-01T00:00:00Z",
    actor_types=["user_actor"],
    group_by=["actor", "product"],
    limit=100,
)

for row in rows:
    actor = row.group.actor
    if actor is not None and actor.type == "user_actor":
        print(f"{actor.user_id} {row.group.product}: {row.cost.amount}")
```